**Q: I've always grabbed Claude's answer with `response.content[0].text` in Python. Is that still the right pattern?**

It's no longer safe to rely on. A Claude API response holds a list of content blocks, each with a `type`, and the first one isn't guaranteed to be text. The Claude Cookbook guide "Summarization with Claude" cautions in its helper code that current models may return a leading thinking block, so you shouldn't index `content[0]`. With the Anthropic Python SDK, the guide filters for text blocks and concatenates them:

```python
text_blocks = [block.text for block in response.content if block.type == "text"]
text = "".join(text_blocks)
```

This skips a thinking block if there is one and collects all the text, however many blocks it spans. Check that `text_blocks` isn't empty, too: a response can contain no text, for example when the whole `max_tokens` budget went to thinking.